A platform engineer at a retailer keeps getting the same message from analysts: "How much of my allowance is left?" The company routes Claude Desktop through its own model gateway, which enforces limits per person, and he has been looking up the numbers by hand.

Claude Desktop v19.56994.1 (2026-12-22) added each person's own limits at the model gateway to Settings > Usage in third-party (3P) deployments. The app also shows a notice when someone is near a limit. The feature applies where people sign in through the organization's identity provider or a credential helper.

His part is on the gateway, which has to answer this request:

```
GET /api/oauth/usage
```

Once it does, analysts on that version open Settings > Usage and read their own limits.